**Q: New to computer use in Claude Code. Do I need to keep my hands off my Mac while Claude works in my apps?**

On macOS 15 or later you don't. Claude Code 2.1.340, released December 8, 2026, changed computer use on those macOS versions to work in the background, so you can keep using your Mac. If you prefer the earlier behavior, run `/config` and change the option called "How Claude uses the apps you allow". The background change was specific to macOS 15 or later. One release earlier, 2.1.339 (December 7, 2026) had changed computer use to require macOS 14 or later.